**New to this. What pieces make up the Claude Cookbook's evaluator-optimizer code?**

The December 2024 recipe, which pairs an LLM call that generates with an LLM call that evaluates, consists of three Python functions. `generate` produces or improves a solution, `evaluate` judges whether a solution meets the requirements, and `loop` keeps calling those two until the requirements are met. They rely on two helpers imported at the top:

```python
from util import extract_xml, llm_call
```

`llm_call` sends a prompt to the model and gives back its response. `extract_xml` pulls out the content of a named XML tag from that response. Together they look like this:

```python
response = llm_call(full_prompt)
thoughts = extract_xml(response, "thoughts")
```